An updated `max_list_cost` may be larger or smaller than the one it replaces on a Claude Managed Agents session budget (beta `managed-agents-2026-04-01`). The field holds the session's hard spend cap, in cents and USD only, and you change it by posting a new `budget` object to `/v1/sessions/$SESSION_ID`. Only one floor applies: the session's consumed list cost, meaning what it has already spent at list prices. The new cap has to exceed that figure. For a session capped at $25.00 that has consumed $10.00, both `"1500"` ($15.00) and `"4000"` ($40.00) clear the floor.